**Our agency just picked up a client who already advertises on Quora, and I'd like to look over their whole account before touching it. Does the Automations.app plugin for Claude have something for that?**

It does. The skill you want is `quora-ads-account-review`, part of the Quora Ads Optimizer - Automations.app plugin in the Claude marketplace. Its job is to audit Quora Ads accounts, and Automations.app describes three moments when that audit comes first: before you reallocate budget, before you diagnose underperformance, and before you onboard a new advertiser. Taking on a new client falls under the third of those.